**Whose version is this?**

At an accounting firm, two teams upload to the same tax-checklist plugin. After a failed upload, a developer sees a new version in the list and guesses from its timing that it is hers. Timing alone cannot separate her upload from a colleague's.

The Claude Platform Plugins API records the creator of each plugin and version in `created_by`. An object counts as yours when `created_by` is an `api_actor` whose `api_key_id` matches the API key that you uploaded with.

To learn that ID, she reads something that the same key uploaded earlier and takes the `api_key_id` from its `created_by`. She then compares it with the new version's value. These checks are reads, so the key needs a read scope as well as `write:plugins`. When several runs share one key, the version's `release_notes` must be compared too.